The National Domestic Workers Alliance (NDWA) gathered a cohort of members from its home care council and visited San Francisco to meet technology leaders before it settled on AI as a tool. The group brought prepared questions about the opportunities and harms of AI for domestic work. Alistair Stephenson, NDWA's Chief Strategy and Impact Officer, said the organization went through research, worker organizing, and governance just to get to the question, and did not presuppose AI was "some kind of silver bullet."